**`list_prompts` in a Python MCP client**

`list_prompts` is an async method of a Python Model Context Protocol (MCP) client that returns the prompts available from the MCP server. It takes no arguments besides `self`. The method awaits the `list_prompts()` function of the client's session and then returns the `prompts` attribute of the result, annotated as `list[types.Prompt]`.

```python
async def list_prompts(self) -> list[types.Prompt]:
    result = await self.session().list_prompts()
    return result.prompts
```